**Q: As I understand it, I don't have to watch for hung workers during the Claude Code Migration Kit's translation step, because that's on the orchestrator. Correct?**

A: Correct. The prompt `prompts/04-translation-kickoff.md` tells the orchestrating Claude, "Stalls are yours to heal, not mine to notice."

It sets a progress invariant for detecting them: the count of translated files on disk must grow between polls. A worker that shows no growth for three minutes is treated as failed. Claude is then told to recover that worker's output from the journal or from disk and to report the stall. You still hear about each stall, but spotting it and recovering from it are assigned to Claude.